# How to inspect one MCP server without a config file

The MCP Inspector can connect to a single Model Context Protocol server named directly on the command line. This is called an ad-hoc target, and it replaces a catalog or config file.

**1. Put the mode flag first.** `mcp-inspector` is a launcher whose parsing ends at the first argument it does not own. Everything from there on is forwarded unchanged to the client, so `--cli` or `--tui` belongs at the start. With no mode flag you get the web client.

**2. For a local stdio server, give the command as positional arguments.**

```bash
mcp-inspector node build/index.js
```

**3. Set up the process if it needs it.** `--cwd <path>` sets the working directory of the stdio server process, and `-e <KEY=VALUE>` sets an environment variable. Repeat `-e` once per variable. Web, CLI, and TUI all accept both flags.

```bash
mcp-inspector --cli node build/index.js --cwd /srv/myserver \
  -e LOG_LEVEL=debug -e REGION=west --method tools/list
```

**4. For a remote server, give a URL and a transport.** `--server-url <url>` is the address of an SSE or HTTP server, and `--transport <type>` is one of `stdio`, `sse`, or `http`. All three clients define these two flags, and they apply to ad-hoc targets only.

```bash
mcp-inspector --server-url https://api.example.com/mcp --transport http
```

**5. Add HTTP headers when the server expects them.** `--header "Name: Value"` is repeatable and applies to HTTP/SSE servers. The web client accepts it only with an ad-hoc HTTP/SSE server, which this command provides:

```bash
mcp-inspector --server-url https://api.example.com/mcp --transport http \
  --header "X-Team: blue" --header "X-Trace: 1"
```